Google Cloud customers who want quicker output from Claude Opus 5.6, and accept a premium price for it, can set `speed: "fast"`. The setting works on Claude Models on Google Cloud (Anthropic managed) and on Claude Models on Google Cloud (Google managed). For the second of these, it belongs on a Messages API request and the prices come from Google Cloud. The feature this enables is fast mode.